A `nullptr` controller in the Zoom Windows Meeting SDK means the feature is not available in that SDK app type or meeting state, according to the troubleshooting notes in the Zoom plugin's guide (partner-built, in Anthropic's knowledge-work-plugins repository). The guide suggests three checks: confirm the app is in a meeting, shown by the status `MEETING_STATUS_INMEETING`; verify the SDK app's permissions in Zoom Marketplace; and remember that some controllers are only available to hosts or co-hosts.